**To debug something, I'd like to take a domain entry out of a Claude Tag Bundle for an afternoon and re-add it later. Any risk?**

There is one, so check first. In the Claude Tag API (beta, Claude Enterprise organizations only), some Claude organizations have restricted changes: they can't add repositories, plugins, credentials, or domain entries to a Bundle. The delete may succeed while the re-add is refused, which leaves the Bundle without the entry.

The restrictions cover organizations with a restricted compliance configuration, those that use or are approved for a customer-managed encryption key (CMEK) or where Anthropic cannot rule one out, those that store data outside the US, and those not enabled to run Claude's sessions in the cloud. Your Anthropic account team can tell you what your organization can change.